A typed wrapper is taking shape at a plant-nursery inventory company, and its author needs to decide what the method for "prove the log only grew" should accept and reject.

The method calls `GET /v1/compliance/transparency_log/consistency` on the Compliance API, part of the Access Transparency transparency log (beta). The endpoint has two parameters. `from` is a required integer holding the tree size of an earlier checkpoint, the signed statement of the log's contents that you saved. It must be at least 1 and at most the latest checkpoint's tree size. `organization_id` is an optional string.

A `from` below 1 returns `400`, and so does one greater than the latest tree size. The wrapper can reject values under 1 locally. The upper bound depends on the latest checkpoint, so with a latest size of 1207, `from=1207` is valid and `from=1208` is not.